**I'm a new student in our housing clinic, and my professor set us up with Claude for Law School Clinics. I just need to send a client a note confirming her appointment and asking her to bring her lease. An older handout mentions `plain-language-letters`. Is that what I use?**

That handout is out of date. In the legal-clinic plugin from Anthropic's claude-for-legal repository, `plain-language-letters` is deprecated, and routine client correspondence moved to the skill in `skills/client-letter/`. You call it with the kind of letter as an argument:

```
/client-letter [type]
```

Appointment confirmations, document requests and brief "we filed it" updates all belong there, so both parts of your note fit. As with every output of the plugin, the letter is a draft for student analysis and attorney review.